**Restrict to Always ask and ask rules for MCP skills**

The **Restrict to Always ask** option, or an ask rule, makes Claude get your approval each time it loads an MCP skill in Claude Code (v2.1.331 or later). An MCP skill is one that an MCP server provides alongside its tools. The requirement holds in auto, plan, and `bypassPermissions` modes as well. There is a gap to know about: when you type a skill's command at the prompt or send it over Remote Control, the skill can load without approval.